A short request such as `/feature-dev Add caching` leaves open what should be cached, what the performance requirements are, and whether a caching solution is preferred. Anthropic's Feature Development Plugin begins by settling what is to be built: an unclear request is clarified, the underlying problem is asked about, constraints and requirements are identified, and a summary goes to the user for confirmation. This opening step of the `/feature-dev` workflow is Phase 1, called Discovery.